**Q: A Claude Code session I hadn't touched for a couple of weeks got archived in VS Code without my doing anything. Can I set it to 30 days?**

Thirty isn't among the choices. The Claude Code VS Code extension archives sessions automatically through `claudeCode.archiveInactiveSessions`, which counts days without activity. The accepted periods are `1`, `2`, `7`, and `14`, and the default is `14`, which matches what happened to your session.

Since 14 days is the longest period, the way to keep sessions unarchived beyond that is to set the value to `0`, which turns automatic archiving off. The setting requires extension v2.1.265 or later.